Consider a conversation in which a person steps away for 45 minutes between turns. Anthropic priced that pattern on a 5-issue triage session. The plain 5-minute prompt cache cost $1.43 USD on Claude Fable 5.2 and $1.68 on Claude Fable 5.1. Holding it warm with keep-alive requests (`max_tokens: 0` calls on the unchanged prefix) cut that to $0.65 and $0.71, not counting sessions where keep-alives were lost. The lowest bills, $0.53 and $0.59, went to the 1-hour prompt cache.